**Worked example: statistics with Claude's code execution tool**

*Goal:* get the mean and standard deviation of the numbers 1 to 10 from Python that actually runs, using the Anthropic Python SDK and `claude-opus-5`, without hosting anything.

*Approach:* code execution is one of Claude Platform's server tools. The developer declares a server tool in the `tools` array and Anthropic executes it on its infrastructure, so the developer neither implements the tool nor maintains a sandbox.

```python
import anthropic

client = anthropic.Anthropic()

code_response = client.messages.create(
    model="claude-opus-5",
    max_tokens=1024,
    tools=[{"type": "code_execution_20260120", "name": "code_execution"}],
    messages=[
        {"role": "user", "content": "Calculate the mean and standard deviation of [1, 2, 3, 4, 5, 6, 7, 8, 9, 10]"}
    ],
)

for block in code_response.content:
    if block.type == "server_tool_use":
        print(f"Tool call: {block.name} — {block.input}")
    elif block.type == "bash_code_execution_tool_result":
        print(f"stdout: {block.content.stdout}")
    elif block.type == "text":
        print(block.text)
```

*Reading the response:* server tools add block types that sit next to the usual `text` blocks, one for the call and one for its result. Each branch of the loop handles one type.

| `block.type` | What it carries | Where to read it |
|---|---|---|
| `server_tool_use` | The tool call | `block.name`, `block.input` |
| `bash_code_execution_tool_result` | The sandbox output | `block.content.stdout` |
| `text` | The answer | `block.text` |

*Result:* the script shows the Python that `claude-opus-5` wrote, the stdout from the sandbox that ran it, and a final answer in text. The one tool declaration, with type `code_execution_20260120` and name `code_execution`, was the only setup needed for the sandbox.